**Laying out a `tools` array for both tool search and prompt caching: what stays undeferred?**

*Experienced with the Claude API, first time combining the two features.*

Two needs point to the non-deferred group. First, your 3–5 most frequently used tools should remain non-deferred, so their definitions are in context without a search. Second, the `cache_control` breakpoint for prompt caching has to sit on a non-deferred tool. The API returns a 400 if one tool carries both `cache_control` and `defer_loading: true`.

A deferred tool therefore looks like this, with no cache setting on it:

```json
{
  "name": "my_tool",
  "description": "Full description here",
  "input_schema": { "type": "object" },
  "defer_loading": true
}
```

Leave `defer_loading` off the tool search tool itself too, since deferring every tool in the request also produces a 400.